**Where a plugin upload lands when no marketplace is named**

An upload to the Claude Enterprise Plugins API does not have to specify which marketplace (plugin container) receives it. Left unspecified, the plugin is placed in an organization-owned marketplace whose source is `manual`, the type filled by uploads. That container comes into existence with the first upload sent to it, so it needs no separate creation step. Its name is the library marketplace.